**I recall that InfoTrack's Claude plugin has contract preparation tools, one with NSW in the name. Have I got that right?**

You have. The InfoTrack plugin for Claude lists four contract preparation tools, all under the `contract_prep__` prefix, and `contract_prep__create_nsw_contract_orders` is the one with "nsw" in its identifier. Two others concern certificates, one to get the applicable certificates and one to order certificates, going by their names. The last refers to updating front pages. In full:

```
contract_prep__create_nsw_contract_orders
contract_prep__get_applicable_certificates
contract_prep__order_certificates
contract_prep__update_front_pages
```

These are distinct from InfoTrack's contract review tools, which use the prefix `contract_review__`.